Documented rollback procedures are the Foundation-tier recovery capability in Anthropic's guide "Zero Trust for AI agents." Foundation is the first of the guide's three tiers and represents minimum viable security for smaller deployments or initial implementations. The capability has three parts: document the steps to restore previous agent versions, test the rollback procedures periodically, and maintain previous versions for rapid restoration. The guide warns that "untested procedures fail when you need them most."